Adding organization risk items in bulk, adding a custom risk item, adding a mitigating note and approving a risk are four actions spelled out in tool names on a Claude marketplace listing. In that order, the tools are `action__ADD_BULK_ORG_RISK_ITEMS`, `action__ADD_CUSTOM_ORG_RISK_ITEM`, `action__ADD_ORG_RISK_MITIGATING_NOTE` and `action__APPROVE_RISK_V2`. All four appear in the tool list of the Sprinto plugin, whose description names risks as something it helps authorized organization users manage.